**When block-or-stay-silent is not enough**

Priya runs a data pipeline and has a script that checks Claude Code's commands before they execute. Some commands are neither clearly fine nor clearly wrong, and she wants a person to decide on those. Her script can only pass or fail.

That limit comes from exit codes. A Claude Code hook, a shell command run at a lifecycle event, can use them only to block (exit 2) or stay silent (exit 0). For more control, the hook exits 0 and prints a JSON object to stdout. Her `PreToolUse` hook can escalate to the user like this:

```bash
echo '{"hookSpecificOutput": {"hookEventName": "PreToolUse", "permissionDecision": "ask"}}'
exit 0
```

Each hook should stick to one approach: exit 2 with a stderr message to block, or exit 0 with JSON for structured control. Once she moves to JSON, she blocks with `"deny"` in the same field instead of adding `exit 2`.